Moving a Claude Fable 5.2 or Claude Mythos 5.2 computer agent off Amazon Bedrock can surface a new failure: on every other platform, those two models reject the `computer_20251124` tool with HTTP 400. Claude Opus 5.5 rejects it on the Claude API, and Claude Opus 5.6 and Claude Sonnet 5.6 reject it as well. In all of these situations the message text is `does not support tool types: computer_20251124`, and the tool to adopt is `computer_toolset_20260801`.